**Q: My tabular-review workbook from the corporate-legal plugin has empty columns headed "Verified". Those are meant for me to fill in, aren't they?**

They are. The Excel Output Spec for the tabular-review skill in Anthropic's claude-for-legal repository places a `Verified` column on the `Review` sheet after each group made up of a data column and its hidden `_source` column, which holds the quote and location. The column is blank by default, and the reviewer is the one who fills it. It has dropdown validation with three values to choose from: `✓`, `✗` and `?`.